A developer calling Claude through Microsoft Foundry can trace Messages API requests with OpenTelemetry whichever Claude model the request names, but will find no other API listed as supported there. The same holds for three more platforms: Amazon Bedrock, Amazon Bedrock (bedrock-runtime), and Claude Models on Google Cloud (Google managed). These four form the group where the Anthropic SDK's tracing feature, SDK tracing, covers the Messages API alone.